RAG, tool use and stronger guardrails are three common strategies for improving a Claude customer support chatbot in complex scenarios. They go beyond standard prompt engineering techniques and guardrail implementation strategies, and each one targets its own problem:

- Retrieval Augmented Generation (RAG) reduces the latency that comes with long context.
- Tool use integrates real-time data into responses.
- Strengthened input and output guardrails address misuse, out-of-scope queries and inappropriate responses.